A stolen sign-in is far less useful to an attacker when the Claude apps accept the organization's users only from approved networks. Claude Enterprise organizations get that protection from an IP allowlist of their own, a beta feature. Setting it up is open to owners and primary owners, who should note that the restriction reaches every member of the organization, themselves among them.